Spacefast, a Claude marketplace plugin for publishing websites, dashboards, reports and small web tools, lists a range of tools. Among them are `choose_space`, `archiveSpace`, `addSpaceLabel`, `applySpaceRuntimeChanges`, `analyzeSpaceSourceConnection`, `acknowledgeSpaceContentSync`, `cancelBuild` and `askDocs`. Most of these names refer to Spaces, which users publish and manage for their team after connecting a Spacefast account.